`recurrence_prior_capa_failed` is the recurrence input that Claude for Manufacturing's root-cause-capa skill treats as carrying the highest signal. It says that a previous investigation reached a conclusion, somebody implemented a fix, and the problem came back anyway. Either the earlier root cause was wrong, or the corrective action never really happened. The skill says that both possibilities are worth stating, and that the earlier 8D problem-solving report is worth reading before a new one is proposed.